**One parcel question, a warehouse worth of rows**

A customer asks a bicycle shop's support agent where a single order is. The agent, built on the Claude API, has one tool for orders, and it returns every order on file. All of those rows land in Claude's context as input tokens so that one can be read.

Redesigning the tool fixes this. A narrow accessor takes an identifier and returns only the matching record, and it is preferable to a broad data dump. An insurance example shows the pattern:

```
get_policy(claim_id)   # prefer: narrow accessor
get_all_policies()     # avoid: data dump
```

The shop's equivalent looks up one order by its number. Where a list is truly needed, give the list tool `limit`, `fields` and `date_range` parameters so Claude can ask for a few rows, chosen columns and a time window. Narrower tools can mean extra turns, so check cost per completed task against an eval.